**Q: We still offer Claude Sonnet 4.5 in our Bedrock model list. Does the provider review its shell commands in Manual mode too?**

It doesn't in the main conversation. In Claude Desktop on 3P 19.39161.1 or later, Claude tab sessions in **Manual** mode ask the inference provider to review shell commands, but earlier models are an exception. On an earlier model, Claude's main conversation doesn't ask for the review and sends no session details for it. Your `builtinToolPolicy` configuration key therefore decides on every command.

The earlier models are the Claude 3 models (including 3.5 and 3.7), Claude Opus 4 and 4.1, and Claude Sonnet 4 and 4.5.